Something feels off about a photographer's draft to a real estate office, which begins by praising the agency's beautiful listings. He cannot say what is wrong. The outreach-composer skill in Anthropic's Small Business plugin uses a slop test, a self-check for patterns that make copy read as machine-written, and lists its four fastest checks:

- Would the owner say this sentence out loud? If not, rewrite it.
- Could the message be sent to any other company with two words changed? If yes, it is not personalized.
- Does it open with a compliment about the prospect's business? Delete it, because everyone does this and everyone recognizes it.
- Is there a phrase the owner has never used in their life? Cut it.

The photographer's opener fails the third check, so the compliment goes.